The scvi-tools skill in Anthropic's bio-research plugin, a guide to deep learning analysis of single-cell data, lists three critical requirements for scvi-tools models. The first is raw counts: the models require integer count data. The second is gene selection, using 2000-4000 highly variable genes. The third is batch information, which is specified through the `batch_key` argument for integration.